**Q: I take it not everything in the Claude Security plugin's Early Reachability Audit inventory is a finding?**

Right. The inventory lists sensitive or complex code reachable early, meaning before the authentication, interaction or protocol state boundary. Findings are the subset where that reachability is wrong:

- items classified unintended-early on any boundary;
- state-ordering gaps, where input is processed before the transition supposed to gate it;
- boundary bookkeeping defects, such as a mechanism that authenticates without recording the crossing, or state shared across connections before identity.

A transition that is cheap for an attacker to drive makes a gap more reachable, not less of a gap. A defect that fits no named shape is recorded under its own description and never forced into one.